**Q: Layout of the `agents` quickstart? What lives where?**

The `agents` project in anthropics/claude-quickstarts, a minimal educational implementation of LLM agents on the Claude API, has three components:

- `agent.py` manages Claude API interactions and tool execution.
- `tools/` holds the tool implementations, covering both native tools and MCP tools.
- `utils/` holds utilities for message history and for MCP server connections.

To see how the agent talks to the Claude API and how tools get executed, read `agent.py`. The tools themselves are implemented under `tools/`. Note that MCP appears in two places: the MCP tool implementations are in `tools/`, while the utilities for connecting to MCP servers are in `utils/`.